Porting a middleware between Anthropic SDK languages means rewriting the line that forwards the request to the next handler. Two languages pass a second argument: C# writes `next(request, cancellationToken)` and Java writes `nextClient.execute(request, requestOptions)`. Ruby and Rust invoke a method with the request alone, as `call_next.call(request)` and `next.run(request)` respectively. The remaining four call the handler directly: `next(req)` in Go, `$next($request)` in PHP, `next(request)` in TypeScript, and `call_next(request)` in Python.